Staff at a print shop should see one readable sentence about which press is free. The developer's script finishes without trouble, but printing its return value shows a whole structured object.

The script uses the beta tool runner in the Claude Python SDK, which runs tools in a loop until Claude is finished. Its `.until_done()` method returns the final message, and that message keeps its parts in `content`, a list of blocks. Claude's written answer is in the blocks whose `type` is `"text"`, so the fix is to walk the list and print their `text`:

```python
# list_press_jobs is a function decorated with @beta_tool
final_message = client.beta.messages.tool_runner(
    model="claude-opus-5-6",
    max_tokens=1024,
    tools=[list_press_jobs],
    messages=[{"role": "user", "content": "Which press is free on Friday?"}],
).until_done()

for block in final_message.content:
    if block.type == "text":
        print(block.text)
```